**Q: My wrapper adds `strict: true` to every tool and sometimes forces a specific tool call. It fails on Claude's computer use toolset. What isn't allowed?**

On client toolset entries in the Messages API (`computer_toolset_20260801` and `browser_toolset_20260801`), each of these returns `invalid_request_error`:

- `strict: true`
- `input_examples`
- A code execution caller in `allowed_callers`. Programmatic tool calling isn't supported, and only `["direct"]` is accepted.
- A `tool_choice` of type `tool` that names the toolset or one of its member tools, such as `screenshot`

Both habits of your wrapper are on that list. Skip `strict: true` for these two types, and when you set `tool_choice`, use `auto`, `any` or `none` in place of naming the toolset or a member.